**Claude Code with a long-lived API key under a CVP grant**

Using Claude Code interactively with a static API key is not permitted for a customer with Red Team Access, and customers with Defense Access must stop doing so by December 15, 2026, their Cutoff Date. Claude Console, Claude for Enterprise, and Anthropic's other application surfaces are covered in the same way. This is the Credential Management provision of Anthropic's Cyber Verification Program for the first-party API and Console, which disallows static or long-lived API keys there.